**Questions and Answers on MCP Server Dev**

*What is MCP Server Dev?*
It is a plugin in the Claude plugin marketplace, with the identifier `mcp-server-dev`. Its skills guide the design and construction of MCP (Model Context Protocol) servers that work with Claude.

*Which topics does the guidance address?*
The marketplace listing gives four: deployment models, tool design patterns, auth, and interactive MCP apps. The deployment models named in its summary are remote HTTP, MCPB and local.

*Does it support both TypeScript and Python?*
Yes. One task of the plugin's `build-mcp-server` skill is to pick a framework, and the two it picks between are the TypeScript SDK and FastMCP for Python.

*How does it approach a server that sits in front of a large API?*
The same skill selects a tool-design pattern, meaning the way a server's capabilities are laid out as tools. For large APIs the option is search+execute. The other pattern available to `build-mcp-server` is one-tool-per-action.

*Is there reference material beyond the guided steps?*
The plugin's skills include reference files. Their subjects, as the listing states them, are auth flows, widget templates, iframe sandbox constraints, manifest schemas and security hardening guidelines.